Halfway through a long session, Jonas's support agent can no longer reach its ticketing server, and he has been restarting everything to recover. The server is attached through MCP, the open standard for connecting tools to an agent. `ClaudeSDKClient` in the Claude Agent SDK for Python has two async methods for diagnosing and repairing this inside the session.

`get_mcp_status()` returns an `McpStatusResponse` describing the status of every configured MCP server, which shows Jonas where the problem is. `reconnect_mcp_server(server_name)` then retries the connection to a server that failed or was disconnected.

```python
from claude_agent_sdk import ClaudeSDKClient


async def repair(client: ClaudeSDKClient):
    status = await client.get_mcp_status()
    print(status)
    await client.reconnect_mcp_server("tickets")
```

Here `"tickets"` is the name under which he configured that server.